A ferry operator's travel-alert service is about to move to a different Claude model on a different platform. Its developer keeps a home-made spreadsheet, filled in from memory and forum posts, of which setups mark their text as AI-generated. Several cells are blank.

Anthropic publishes the answer. Text from supported Claude models carries Anthropic's text watermark, and the support article "How Claude marks AI-generated content" lists the models and platforms that it covers:

https://support.claude.com/en/articles/16266773-how-claude-marks-ai-generated-content

The developer looks up both the new model and the new platform there instead of guessing. When the operations manager asks for background on the watermark itself, a second page fits that question, "How Claude's text watermark works" on anthropic.com:

https://www.anthropic.com/news/claude-text-watermark

The first link settles coverage, and the second explains the background.